Every change costs Tunde the same routine. He copies a function into a chat window, explains the surrounding code, pastes the suggested edit back into his editor, runs the tests himself and reports the failures by hand.

Claude Code performs that routine through its agentic loop, the cycle it follows once it is given a task. The loop has three phases: gather context, take action and verify results. They blend together and repeat until the task is complete. Claude uses tools throughout, searching files to understand the code, editing to make changes and running tests to check its own work.

Tunde runs `claude` in his project directory and describes the change he wants. The searching, editing and testing that he used to relay by hand then happen inside the loop, and he can interrupt at any point.